Helena by Enrich Labs relies on the user's Enrich Labs account for its working context. The plugin connects Claude to Helena, an autonomous AI marketing agent, and its Claude marketplace listing addresses the user directly on this point: "Helena works with the brand and integrations already connected to your Enrich Labs account."